**Tuning memo: which knobs can move during a long report-writing thread**

Our report agent runs on `claude-opus-5-6` over a Claude API message thread, a beta feature in which the server keeps the conversation briefly and each continue request sends only new messages. Several per-turn adjustments were proposed, and this memo sorts them.

**Approved.** Outline turns can use a small `max_tokens` and drafting turns a large one. The final draft can set `stream` while background turns don't. `stop_sequences`, `metadata` and `service_tier` may also vary by turn, and so may other fields that the message threads rules don't name.

**Rejected.** Three proposals touch fixed fields, which must equal the create request's values on every call:

- altering `thinking` or `output_config` for hard sections,
- changing `tool_choice` on the last turn,
- adding a second beta to the `anthropic-beta` header midway.

Each would return a 400 error coded `thread_fingerprint_mismatch`, with a message that names the differing fields. The remaining fixed fields are `model`, `context_management`, `mcp_servers` apart from authorization tokens, the `skills` in `container`, and the top-level `cache_control`.

**Caching.** Because the top-level `cache_control` is fixed, we choose it at create time and send `{"type": "ephemeral"}` on every request. Nothing will be cached before the full conversation plus `system` and `tools` reaches the minimum cacheable length. Breakpoints on `system` or `tools` work differently: they go out once, attached to those fields on the create request. Resending `system` later to restate its breakpoint is not an option, since `system` or `tools` on a continue request returns a 400 error even when the value is `null`.